Kwame writes reporting code for a freight company, and it consumes output from a colleague's shipment lookup tool. Some fields are missing, and the same value shows up under different names in different responses. He wants to tell the colleague what machine-readable output should contain.

The tool lives on an MCP server using v1 of `@modelcontextprotocol/sdk`. The mcp-builder skill in the anthropics/skills repository includes a Node/TypeScript guide for such servers, to be used only on projects that already depend on v1. For JSON, its machine-readable output format, the guide sets three rules: return complete, structured data suitable for programmatic processing; include all available fields and metadata; and use consistent field names and types.

This differs from the guide's Markdown format for human readers, which omits verbose metadata. In JSON that metadata stays in. Kwame can ask for every available field, each with one name and one type across responses.